Unicode escaping and forward-slash escaping are two aspects of serialized JSON that vary between Claude model versions when the model produces tool inputs, the arguments that Claude supplies when it calls a tool on the Claude API. Because the escaping differs, an application that compares tool inputs as strings can find that its comparisons fail with newer models. Parsing the JSON with `json.loads()` or `JSON.parse()` is the fix.